Suppose a job reads 2 million input tokens and writes 1 million output tokens. At $4 / MTok for input and $20 / MTok for output (MTok is one million tokens), the base cost is $8 plus $20, or $28. Those are the rates of Claude Opus 5.6 (`claude-opus-5-6`). Sending the same work through the Batch API, which takes 50% off both input and output, brings the total to $14.